Short briefs go in and long property descriptions come out of a listing writer for holiday rentals. Its developer shows hosts a predicted price before each run and is asked why the real charge lands higher.

The prediction comes from token counting on the Claude API, and the formula explains the gap. It takes `input_tokens`, returned by `client.messages.countTokens` in the TypeScript SDK, and multiplies it by the model's price per input token:

```typescript
const countResponse = await client.messages.countTokens({
  model: "claude-opus-5-6",
  messages: messages,
  system: system,
});
const estimatedInputCost = countResponse.input_tokens * 0.000004; // $4/1M tokens
```

Two limits apply. The result is an estimate, and it accounts for input only, so the description that Claude writes back is not in it. The multiplier shown belongs to `claude-opus-5-6`; another model needs its own input price. The honest label for the hosts' screen is "estimated input cost".